**Can I manage my Claude Platform setup the way I manage the rest of my infrastructure?**

*Our cloud resources all live in Terraform, and every change gets a reviewed plan. Our Claude setup is the odd one out. Is there an infrastructure-as-code option?*

Yes. The Anthropic Terraform provider, currently in beta, manages Claude Platform resources as code. You describe the resources in Terraform configuration files, and changes to them pass through the same review, plan, and apply workflow that your other infrastructure uses. For example, a Claude Managed Agents agent is an `anthropic_beta_agent` resource, and the environment where its tools run is an `anthropic_beta_environment` resource. A teammate can review an edit to either block, look at the output of `terraform plan`, and then run `terraform apply`.